**I committed `"spellcheck": { "enabled": true }` to our repo's `.claude/settings.json` so the whole team gets it in Claude Code, but nothing is underlined. Should it go in `settings.local.json` instead?**

Neither file works. Claude Code ignores `spellcheck` in a project's `.claude/settings.json` and also in `.claude/settings.local.json`. The setting, which controls underlining of misspelled words in the prompt input, is read from exactly three places:

- User settings in `~/.claude/settings.json`, which apply in every project you open
- A JSON file passed with the `--settings` flag, which applies to that session only
- Your organization's managed settings, which apply to every user who receives them

Move the entry to whichever of these you use. Each machine also needs aspell, hunspell, or ispell on its `PATH`.